**What a cache breakpoint covers in a Claude API request**

A cache breakpoint, the `cache_control` marker used by Claude's prompt caching, divides a request in two. Claude caches all processing work up to and including the block that carries the breakpoint. Anything that follows is processed normally, without caching. In the content below, the work on the "Summarize this" block is cached and the work on the "Focus on" block is not.

```json
[
  {"type": "text", "text": "Summarize this ...", "cache_control": {"type": "ephemeral"}},
  {"type": "text", "text": "Focus on ..."}
]
```